Federation rules on a multi-customer issuer, such as the one run by a hosted CI service, must each name your own organization, project, or repository on that platform. A Claude API Workload Identity Federation rule that omits this would accept tokens from all of the issuer's customers. The API does reject such open rules on certain shared issuers, with GitHub Actions and GitLab.com as examples. That check shouldn't be relied on for other issuers, so add the restriction yourself.